**True or false: five beliefs about Claude user profile IDs**

A user profile represents one end customer on the Claude API, and Anthropic issues it an ID that starts with `uprof_`. A request that carries the ID is attributed to that customer.

**"Our own customer number works as the ID."** False. The `anthropic-user-profile-id` header takes the `uprof_` ID only, and it goes on every request made for that customer.

**"A successful response confirms attribution."** False. The response never repeats the ID. A gateway or proxy can strip the header, or a forgotten code path can omit it, and nothing in a successful reply reveals that. Your own logs record what left your service, not what Anthropic received. Your account team can tell you what share of end-customer requests carry an ID.

**"Leaving the ID out is treated like sending a wrong one."** False. With no ID, the request is just not attributed to any end customer. With a malformed or unrecognized ID, the Claude API rejects it with a `400`. That difference gives a test: send `not-a-profile`, then a real ID. A `400` and then a success mean the ID is read on that path. If `not-a-profile` succeeds, it is not.

**"Claude Managed Agents sessions are attributed too."** False. Those sessions ignore user profile IDs, and their requests are also missing from the Logs page in the Claude Console.

**"A customer's requests can be billed to that customer."** True. The feature is linked billing, which bills a user profile's requests to the customer's own Claude organization.